**Customer wants to try a throwaway bucket first. Any catch?**

They'd like to pilot Enterprise Frontier Safeguards (EFS) with a temporary Amazon S3 bucket, then tear it down while we remove the configuration on our side.

**Answer:** There is a catch, so raise it before the pilot starts. After a workspace uses the customer's bucket, your platform can't delete its storage destination. The customer should therefore plan to keep three things: the bucket, their key if they attached one, and Anthropic's access to both. This applies whether the bucket is in Amazon S3 or Google Cloud Storage. Ask them to choose a bucket that they intend to retain instead of a disposable one.